**Evidentiary gap records in the internal-investigation skill**

The internal-investigation skill in Anthropic's claude-for-legal employment-legal plugin records each evidentiary gap, meaning a document or source that should exist but hasn't been found, with six fields. `identified_from` names the log entry or account that raised the gap, `source_to_obtain` says where to get the item, priority is high, medium or low, and status is set to open.

```yaml
- gap_id: [auto-increment]
  description: "[what document/source should exist but hasn't been found]"
  identified_from: "[which log entry or account raised this]"
  source_to_obtain: "[where to get it]"
  priority: [high / medium / low]
  status: open
```